# Onboarding note for new lab members: working in Claude Science viewers

Once you have added Claude Science in Claude, open a chat on a computer and select a result in Claude's answer to see it beside the conversation. Each kind of result comes with its own controls.

| File types | Viewer | Actions |
| - | - | - |
| `.vcf`, `.bed`, `.gff3`, `.gtf` | Genome tracks | Jump to a position; zoom in on variants, genes or regions |
| `.aln`, `.sto`, `.afa` | Sequence alignments | Search the sequences; change their coloring |
| `.mol`, `.sdf` | Small molecules | Compare drawings, formulas and weights |
| `.pdb`, `.cif`, `.mol2`, `.xyz` | Proteins and other 3D structures | Turn the structure; change its style; find residues in its sequence |

Two actions hand something you drew back to Claude.

The first is editing a molecule, which is done on a computer. Ask Claude for a molecule file, open it, and select **Edit** to draw your change. Selecting **Done** and then **Save** has Claude save the edit. The ending differs when you are in a shared chat: **Done** places your drawing in your message, and you follow up by asking Claude to save it.

The second belongs to the single-cell map, the viewer in which each dot is one cell from your data. When a group of cells raises a question, click **Select**, draw an outline around those cells, and click **Ask Claude** to ask about that group.